**Q: If my cookbook notebook solves the reader's problem and the code runs, that's enough to count as a good Anthropic Cookbook, right?**

Not by the standard in the cookbook-audit skill, the notebook-review instructions kept in the anthropics/claude-cookbooks repository. Solving today's problem is only part of what it asks. A good cookbook, according to the skill, also helps users understand the underlying principles behind the solution and encourages them to recognize when and how to adapt an approach. The skill names three outcomes for readers of such a cookbook: they can make more informed decisions about AI system design, they develop judgement about model outputs, and they build skills that transfer to future AI systems. Working code without that explanation meets only part of the definition.